`claude --debug` and `/mcp` are the two tools that the `/plugin-dev:create-plugin` workflow, part of Anthropic's plugin-dev plugin, recommends for testing the hooks and MCP components of a Claude Code plugin. Hooks are a plugin's event-driven automation, and `claude --debug` shows their execution. MCP stands for Model Context Protocol, and `/mcp` verifies the servers and their tools.